**Q: I heard there's a new way for AWS customers to get Claude. What was announced, and when?**

On May 11, 2026, Anthropic announced that the Claude Platform on AWS was generally available. Anthropic described it as a new way for AWS customers to access the full set of Claude Platform features while using AWS authentication, AWS billing and commitment retirement, meaning that spending on it counts against a customer's existing commitments. It did not replace the earlier route: the same announcement said Claude remains available on Amazon Bedrock, where AWS is the data processor. Customers could begin using the Claude Platform on AWS on the day of the announcement.